**Q: After a PHP SDK upgrade, `BetaSkill` seems to mean something different and `SkillGetResponse` is missing. What happened?**

Version 0.45.0 of the Anthropic PHP SDK (2026-08-31) reassigned the name. The beta Messages class `Anthropic\Beta\Messages\BetaSkill`, which was the container skill reference with `skillID`, `type` and `version`, was renamed `BetaContainerSkill`.

The short name `BetaSkill` moved to another namespace. `Anthropic\Beta\Skills\BetaSkill` became the Skill object returned by `create()`, `retrieve()` and `list()` on `$client->beta->skills`. That one class replaced `SkillNewResponse`, `SkillGetResponse` and `SkillListResponse`. When fixing imports, use `BetaContainerSkill` wherever the code refers to a skill in a container, and the `Skills` namespace class wherever it handles a Skill object.